If some sessions on a model in Claude Desktop on third-party (3P) get a 1M context window and others don't, the model's `inferenceModels` entry may set `supports1m` alone. In that case the larger window goes only to sessions a user starts on the picker's **1M context window** entry. Adding `prefer1m`, as in `{"name": "acme-claude-large", "supports1m": true, "prefer1m": true}`, makes all new chats, tasks, and Code sessions request 1M once users relaunch. This pair is for models truly served with 1M, other than gateway aliases of native-1M Claude models, which use `behavesAs`.